"What counts as revenue for us?" is the sort of question staff at a freight-forwarding firm put to their Claude-based reporting assistant. The answer is one definition buried in a large file of finance metrics, and the developer would like a quick way to reach it.

The assistant uses an Agent Skill, a directory with a main `SKILL.md` file plus reference files, arranged with one file per business domain under `reference/`. In such a Skill, `SKILL.md` can carry a "Quick search" section listing grep commands that locate specific metrics in those files:

````markdown
## Quick search

Find specific metrics using grep:

```bash
grep -i "revenue" reference/finance.md
grep -i "pipeline" reference/sales.md
grep -i "api usage" reference/product.md
```
````

Each command pairs a search term with the domain file where that metric is described. The section sits alongside the ordinary links to each reference file, so Claude has both a route to the whole file and a ready-made search.